Site managers on a construction project say "the concrete truck is late" when the function they need is described as rescheduling supplier deliveries. The app's team already runs a semantic ranking service that links such phrases to the right function, and wants Claude to use it to find tools.

The Claude API's built-in tool search tool has two variants: regex, where Claude writes Python `re.search()` patterns, and BM25, where Claude writes natural language queries. For a method that neither provides, such as embedding-based retrieval or semantic search, you can implement tool search on the client.

Define a custom search tool. When Claude calls it, run your ranking and answer with a standard `tool_result` containing `tool_reference` blocks, each naming a tool that was found. The API expands those references into full definitions the same way as for the built-in search. Each referenced tool needs a definition in the top-level `tools` parameter, normally with `defer_loading: true`.